# Exercise Set: Cloud Platform Settings for `ant`

Each problem describes a shell running Anthropic's `ant` CLI, version 1.42.0 or later (newer for `ant apply`). Answer before reading the solution.

**Problem 1.** `AWS_REGION`, `ANTHROPIC_AWS_WORKSPACE_ID` and `AWS_PROFILE` are set. How is `ant models list` authenticated?

*Solution.* The request goes to the gateway of Claude Platform on AWS, SigV4-signed with credentials from the AWS default credential chain. That chain can supply `AWS_PROFILE`, SSO, environment keys or a role. Running `ant auth login` would be pointless, as it doesn't apply there.

**Problem 2.** The team would rather use an API key generated in the AWS Console. Where does it go?

*Solution.* In `ANTHROPIC_AWS_API_KEY`, or piped to `--aws-api-key-stdin`.

**Problem 3.** The shell from Problem 1 still has `ANTHROPIC_GOOGLE_CLOUD_LOCATION` from earlier work. Is that harmless?

*Solution.* No, it outranks the AWS settings. So do `ANTHROPIC_GOOGLE_CLOUD_PROJECT`, `ANTHROPIC_GOOGLE_CLOUD_WORKSPACE_ID`, federation variables, `ANTHROPIC_API_KEY`, `ANTHROPIC_AUTH_TOKEN`, `ANTHROPIC_PROFILE` and `--profile`. Remove them all, then confirm with `ant auth status` that AWS is active.

**Problem 4.** An engineer adds `--base-url` to change the AWS gateway URL, and nothing changes. Why?

*Solution.* Neither `--base-url` nor `ANTHROPIC_BASE_URL` is used on AWS. The override is `--aws-base-url` or `ANTHROPIC_AWS_BASE_URL`.

**Problem 5.** What would target Claude Models on Google Cloud (Anthropic managed) instead?

*Solution.* A project and a workspace ID:

```sh
export ANTHROPIC_GOOGLE_CLOUD_PROJECT="<project>"
export ANTHROPIC_GOOGLE_CLOUD_WORKSPACE_ID="<workspace-id>"
```

The flag equivalents are `--google-cloud-project` and `--google-cloud-workspace-id`. This platform also has no use for `ant auth login`, and other credentials can take precedence over these settings.